On a marina's website, clicking "Tide chart" spawns two windows: a chart that stays and an ad that closes itself immediately. The developer of a charter-boat scheduling agent on `claude-fable-5-1` is unsure which of them to mention.

For the Claude API's browser use tool (`browser_toolset_20260801`), the answer is the one that survives. The `browser_state` block, where the application reports tabs, has a `state_changes` array for side effects. It takes a `tab_opened` entry per tab that the call opened and that remains open when the call completes. Each such `tab_id` must appear in `tabs` too.

```json
{
  "type": "browser_state",
  "tabs": [
    { "tab_id": "tab-1", "title": "Marina", "url": "https://example.com/", "active": true },
    { "tab_id": "tab-2", "title": "Tide chart", "url": "https://example.com/tides" }
  ],
  "state_changes": [{ "type": "tab_opened", "tab_id": "tab-2" }]
}
```

Download events go in that same array.